Working on several repositories at once from one interface is possible when Claude Code runs in the cloud: tasks in different repositories proceed in parallel. Automatic pull request (PR) creation and clear summaries of the changes come with this setup. Anthropic introduced the capability on October 20, 2025 as part of Claude Code on the web, which is known today as cloud sessions.